**Briefing for HR Teams: The Remote Connector for Claude**

**What it is.** The Remote connector, called Remote MCP in its description, is an entry in the Claude marketplace on claude.com. The entry presents it with the line "Connect any AI to your Remote employment infrastructure".

**How it is offered.** The marketplace page includes an "Add to Claude" option.

**What Remote's listing says it can do.** The stated uses are to query workforce data in natural language, build compliance dashboards, plan reorgs, audit contracts, and automate HR workflows. A reorg is a reorganization. These five uses are the listing's own description of the product.

**How many tools it has.** Twenty-four tools are named on the page. Each name opens with either `get_` or `list_`, followed by words for its subject, such as a payroll calendar or employee holidays.

**Which tools concern careers and documents.** Three of the 24 fall in this area:

- `list_employee_career_goals` names employee career goals as its subject.
- `list_career_feedback` names career feedback.
- `list_employee_documents` names employee documents.

All three carry the `list_` prefix. The other 21 tools concern personal and banking data, payroll, time off and calendars, and expenses and contractor invoices.